**A friend at another company uses structured outputs on Claude Fable 5.2 without trouble. Why am I told to strip it from our requests? It works for us on Claude Opus 5.5.**

The likely reason is that your organization uses customer-managed encryption keys (CMEK). In a CMEK organization, Claude Opus 5.5 supports structured outputs and Claude Fable 5.2 doesn't. For each request that you move to `claude-fable-5-2`, remove two things: `strict: true` and `output_config.format`. The checking then becomes your job, so validate the model's output in your own application code before anything downstream consumes it. Requests that stay on Claude Opus 5.5 can keep both settings, since that model supports the feature in CMEK organizations.